# Troubleshooting: `/code-review ultra` runs locally or can't run in Claude Code

**Symptom.** You ran `/code-review ultra` expecting ultrareview, Claude Code's research-preview cloud review by a fleet of reviewer agents, but you got a local review in your session, or ultrareview isn't usable.

**Check your provider.** Ultrareview isn't available on Amazon Bedrock, Google Cloud's Agent Platform or Microsoft Foundry. With any of those providers, `/code-review ultra` performs a local review in the session instead.

**Check your version on Team and Enterprise plans.** These plans need Claude Code v2.1.321 or later, and an earlier version turns `/code-review ultra` into a local review. The same plans also require access to cloud sessions and usage credits turned on for the organization.

**Check how you are signed in.** The review runs as a cloud session on Anthropic's infrastructure, so it needs authentication with a claude.ai account. To move off an API key:

1. Unset `ANTHROPIC_API_KEY`, or any other credential that takes priority over a `/login` sign-in.
2. Restart Claude Code.
3. Run `/login` and use your claude.ai account.

**Check your environment variables.** Ultrareview depends on feature-flag fetching. Claude Code skips that fetch when an environment variable such as `CLAUDE_CODE_DISABLE_NONESSENTIAL_TRAFFIC` is set, so look for it in the environment that launches Claude Code.

**If ultrareview remains out of reach,** review the changes on your own machine with the local command:

```text
/code-review
```